**Case 14 failed, got rerun automatically, then passed. How does hill-climbing count it?** This is the eval for our Claude-powered meeting-notes agent.

Count it as a fail. When you hill-climb (change the app, rerun a fixed eval, repeat), the `/claude-api hillclimb` default is strict per-attempt scoring, so a case that passed only on retry is marked failed. The app's owner may decide otherwise, but that has to be their decision. The retry touches cost as well. Your runner made an additional attempt on case 14, and that attempt must show up in cost accounting instead of being silently absorbed.